A developer of a meeting-notes app updated a lockfile next to her eval runner, and the next `/claude-api hillclimb` round ended immediately with exit code 2. She suspects a crash and starts searching her app code for a bug.

The exit comes from the eval scaffold's harness-integrity gate, a check that detects changes to the files that make up the eval harness. The runner computes a hash over itself, any lockfile beside it or in the directory it is run from, and the files listed in `_state.json.harness_paths`. It compares the result with the hash last recorded with `--approve-harness`. When the two differ, the runner exits with code 2. Her lockfile update changed the hash. After looking at the diff, she can run the runner with `--approve-harness` herself to record the new hash.